An escape-room designer's app offers three buttons for generating clue chains: quick, normal and exhaustive. The developer needs to know what values Claude accepts for how hard it works, and what happens when nothing is sent. The Claude API setting is `output_config.effort`, which controls thinking depth. It has five levels: `low`, `medium`, `high`, `xhigh` and `max`.

An unset effort means different things on different models. Claude Opus 5.6, Claude Sonnet 5.6 and Claude Opus 5.5 fall back to `medium`, while Claude Opus 5 falls back to `high`. A "normal" button that sends nothing would therefore shift level when the model changes between those groups. Naming the level in the TypeScript request avoids that:

```typescript
const response = await client.messages.create({
  model: "claude-opus-5-6",
  max_tokens: 16000,
  output_config: { effort: "max" }, // the "exhaustive" button
  messages: [{ role: "user", content: "Design a four-step clue chain set in a lighthouse." }],
});
```